**Organization-level spend limit: set it with care**

The organization-level spend limit in Claude Enterprise caps spending for the entire org, and all accounts lose access to Claude Enterprise once it is hit. For that reason Anthropic advises caution when choosing its value. Anthropic still recommends implementing it, along with limits at the group level and the individual level. After migration from Standard and Premium seats to the single Claude Enterprise seat, an existing org-level limit carries over and applies to all consumption rather than only usage credits, so a low cap may need raising before migration.